**Ask an operator: "My Docker Compose MCP tunnel setup failed behind our proxy. Where do I put the address?"**

*"We tried to set up an MCP tunnel for Claude Enterprise with Docker Compose before learning that outbound traffic must use an HTTP forward proxy. I planned to export `HTTP_PROXY`, `HTTPS_PROXY` and `NO_PROXY` everywhere."*

One of those three is enough. Set `HTTPS_PROXY` and leave `HTTP_PROXY` unset. `NO_PROXY` has no job here, because nothing but connections to Anthropic uses the forward proxy. The value begins with `http://`, despite the variable's name.

Keep the `docker-compose.yaml` and `.env` files from the failed attempt, since you need them. In `docker-compose.yaml`, two services get the address:

```yaml
tunnel-client:
  environment:   # existing key
    HTTPS_PROXY: http://proxy.example.corp:3128
setup:
  environment:   # new key
    HTTPS_PROXY: http://proxy.example.corp:3128
```

The excerpt shows only the relevant lines. If you removed the `setup` service in order to use your own server certificate, there is nothing to add for it.

The variable does not replace the network arrangements, so confirm three things:

1. The proxy at that address allows the stack's connections to Anthropic.
2. Other outbound connections, image pulls among them, have some path out.
3. If your organization has an IP allowlist, it includes the proxy's egress address.

For a future install from scratch, reverse the order that you followed. Forward proxy preparation comes before the Docker Compose setup, or the Helm setup, where the equivalent file is `values.yaml`. At that point the install's own files don't exist yet, so the step of setting the address is skipped while they remain unwritten.